**Caching the document while the chunk changes**

Across requests that ask Claude to describe the chunks of one document, the document stays the same and only the chunk differs. The Claude Cookbook contextual retrieval guide of September 13, 2024 splits its one user message accordingly: the document, wrapped in `<document>` tags, comes first, and the per-chunk instructions follow in a second text block left unmarked. What makes the first block reusable through prompt caching is the `cache_control` field set to type `ephemeral`, as this Python excerpt shows.

```python
DOCUMENT_CONTEXT_PROMPT = """
<document>
{doc_content}
</document>
"""

content = [
    {"type": "text",
     "text": DOCUMENT_CONTEXT_PROMPT.format(doc_content=doc),
     "cache_control": {"type": "ephemeral"}},
    {"type": "text",
     "text": CHUNK_CONTEXT_PROMPT.format(chunk_content=chunk)},
]
```